**Q: Does the name I pick for an added model matter on self-hosted Claude Managed Agents, or is the ID just a label?**

It matters. The server looks at whether the ID you add under `models.settings` is a known model's ID followed by a hyphen and more text, such as a known ID with `-eu` on the end. Two fields depend on that pattern.

When the ID matches, `fast_supported` (whether the model accepts `speed: "fast"`) is not required, and the `64000` default for `max_tokens` does not apply. When it doesn't match, as with `acme-sonnet`, you must set `fast_supported`, and `max_tokens` defaults to `64000`. Since `max_tokens` can't exceed the model's output limit, set it yourself for an added model whose limit is lower than that default.